Anthropic's guide "Building effective AI agents" recommends three practices for getting the best results from AI agents. Teams should start with single agents to prove ROI (return on investment), build observable systems from day one, and evolve their architecture based on what the data tells them. The guide calls this a measured approach and claims that organizations following it consistently outperform those that over-engineer from the start.